While fuzzing an MCP client, a security tester passes a tool argument containing a carriage return and line feed. The client copies it directly into an HTTP header, and an extra header appears in the request.

This is header injection: control characters, especially `\r\n`, let an attacker inject additional headers or end the header section early. SEP-2243 (an MCP proposal for the Streamable HTTP transport, created 2026-02-04, now Final) says clients MUST follow its Value Encoding rules. Those rules keep control characters out of header values and encode non-ASCII values with Base64.

The fix belongs in the client. A value that is unsafe as plain ASCII is Base64-encoded and sent in the `Mcp-Param-{Name}` header, which mirrors the tool parameter, as `=?base64?{value}?=`. The tester should verify details against the current MCP specification, which supersedes the SEP where the protocol changed later.